**When the optional `/v1/models` fields are ignored**

`anthropic_family_tier`, `is_family_default`, `display_name`, `description`, `supports_1m` and `max_input_tokens` are optional fields on the model objects in an LLM gateway's `/v1/models` response. They have no effect when Claude Desktop on third-party (3P) skips that call, which happens when every `inferenceModels` entry is a full model ID and `modelDiscoveryEnabled` isn't `true`. In that case, set the fields of the `inferenceModels` entries instead, such as `anthropicFamilyTier` and `supports1m`.